Test cases for a shopping or merchant agent, the recorded outcomes of running them, and the baseline that CI checks those recordings against all share one home inside the project. In Anthropic's commerce-builder plugin for Claude Code, the `/author-commerce-evals` command puts them in the project's `evals/` directory. The plugin's scaffold, which sets up an agent on the reference packages, is what creates that folder.